Someone who wants to manage Neon projects from inside Claude, by writing requests in ordinary language, can do so through an entry in the Claude marketplace on claude.com. That entry describes itself with the line "Postgres, Object Storage, Managed Better Auth, and more" and offers an "Add to Claude" button. It is the Neon connector, and its listing says Neon projects are managed directly through Claude with natural language commands.